`scheduledTasksEnabled` affects which tools the Claude Code engine has in a Claude Desktop SSH remote session. An engine that starts while the setting is `false` has none of Claude Code's scheduling tools, so `/loop` can't schedule work. An engine that is already running keeps those tools until Claude Desktop replaces it. The setting does not block other triggers: the end of a background command, for example, can still start a turn.